Under the auto permission policy in Claude Managed Agents, announced by Anthropic on September 10, 2026, the server evaluates each agent or MCP tool call. The evaluation has three possible outcomes: the server runs the call, denies it, or pauses for the user's approval. As a result, agents keep moving on routine work and pause when the server can't decide.